Migrating to Claude Fable 5.2 is the step that Anthropic suggests developers on Claude Fable 5 consider, since 5.2 is the current Fable model and Fable 5 is legacy. The move lowers the base price per million tokens from $10 input / $50 output to $8 / $40, and it shifts the reliable knowledge cutoff from January 2026 to June 2026. Nothing changes in the 1M context window, the 128K max output, the always-on adaptive thinking or the `high` default effort.